Best-of-N verification and iterative refinement are both advanced techniques that use more than one request to catch Claude's hallucinations, meaning text that is factually incorrect or inconsistent with the context. They differ in what the extra requests contain. Best-of-N verification sends the same prompt multiple times and compares the outputs, reading any inconsistency among them as a possible hallucination. Iterative refinement changes the prompt instead: an earlier output becomes the input to a follow-up that asks Claude to verify or expand on its previous statements. Neither technique removes hallucinations entirely, so critical information still needs validation.